**Q: Which Check tools in Claude deal with approving payroll, changing payroll items or stopping a payment?**

The Claude marketplace listing for Check, a US payroll infrastructure platform, includes five tools named for those actions. Two concern approval: `approve_payroll` and `approve_external_payroll`. Another pair acts on payroll items in bulk: `bulk_update_payroll_items` and `bulk_delete_payroll_items`. For payments there is `cancel_payment`. All five belong to the server that connects Claude to the Check Payroll API, and they are a small part of the over 270 tools that the listing says the server offers.